**True or false: EFS for your staff's organization**

These statements concern Enterprise Frontier Safeguards (EFS), a beta offering for Claude. The internal organization is the separate organization for staff use at a company that offers EFS to customers.

**1. Accepting terms in the internal organization ahead of time helps the link go through.**
False. Accepting terms with it before it is linked can block the link. So can using it to open the Verification Portal (https://portal.anthropic.com) or requesting zero data retention (ZDR) for it.

**2. A Business Associate Agreement (BAA) with Anthropic lets an organization that processes protected health information (PHI) get EFS by accepting the terms.**
False. On Claude Platform, that acceptance grants access only to organizations that don't process PHI, with or without a BAA. With a BAA, EFS is also not currently available on Amazon Bedrock or Claude Models on Google Cloud (Google managed).

**3. Linking can affect an application to the Cyber Verification Program.**
True. Some access levels can be ruled out by the link. Talk to your Anthropic account team first if you intend to apply for one.

**4. An internal organization created in the portal can send requests without any billing arrangement of its own.**
False. It must have its own credits or a contract first.

**5. EFS goes into a new workspace.**
True. Set it up in a new workspace of the internal organization, after the organization is created or linked and after any copy of Legacy ZDR has finished.

**6. A company that uses US-only inference can skip checking the new organization's workspaces.**
False. Confirm the setting on each workspace before sending requests.